Six months after rolling out Claude Code, a retailer's VP of engineering looks at the delivery dashboard and is puzzled. Developers say they finish features much faster, yet releases reach customers at about the old pace. The change advisory meeting, the handoff to QA, and the two-reviewer rule have not changed.

This is the problem that "The AI-native SDLC playbook", a Claude Academy course about the software development lifecycle (SDLC), addresses. Many engineering teams keep the same approval gates, reviews, handoffs, and policies after adopting agentic coding solutions like Claude Code, and those unchanged steps stall the productivity gains. The playbook's answer is to bring Claude into each stage of the lifecycle so reviews and approvals can keep up with AI-written code. It assumes the VP can change how the organization plans, reviews, tests, and deploys.